**My handler for Inference hooks finishes in about 4.8 seconds, which is under the 5-second default. Why would it still time out?**

The clock doesn't start when your handler does. In Inference hooks, available only to Claude Enterprise organizations, the verdict timeout covers the whole exchange between Anthropic and your AI security server (the HTTPS service that returns allow or deny): the connection, the TLS handshake, the request and the response. A handler that takes 4,800ms leaves only 200ms of the default 5,000ms for everything else.

Your administrator can set the timeout anywhere from 1 to 10,000ms. That one value governs prompts and tool call frames alike, so a slower tool call scan has to fit inside the same budget.